To drop a workspace from a telemetry destination's list from a shell, using the Claude API at `api.anthropic.com`, set three variables: `DESTINATION_ID` (a `tdst_...` ID), `WORKSPACE_ID` (a `wrkspc_...` ID) and `ANTHROPIC_API_KEY`. Then run:

```bash
curl https://api.anthropic.com/v1/organizations/telemetry_destinations/$DESTINATION_ID/workspaces/$WORKSPACE_ID \
    -X DELETE \
    -H 'anthropic-version: 2026-10-21' \
    -H "Authorization: Bearer $ANTHROPIC_API_KEY"
```

This invokes Remove a Telemetry Destination Workspace. Its result depends on the list: the workspace's spans stop reaching the destination under `include` and begin reaching it under `exclude`.